**New to the Claude phone app. I see a couple of icons by the text box. Which one starts a voice conversation?**

Tap the sound wave symbol, which sits next to the microphone icon in the text input field. That is the icon for voice mode, the feature where you speak to Claude and hear it answer. The sequence in Claude Mobile is identical on iOS and Android. Open the Claude app on your device, tap the sound wave icon, pick a voice to personalize the experience, and begin speaking to start the conversation.